`stop_reason` takes the value `compaction` when a Claude Messages API request has `pause_after_compaction` enabled and its input reaches the trigger. The option belongs to threshold compaction, the beta `compact_20260112` edit that summarizes older context. The returned message holds the `compaction` block and no other content, so the answer to the user comes from a follow-up request. One case differs: if safeguards block the summary, `stop_reason` is `refusal`.